An accountant's assistant built in PHP has been reconciling a client's books for some time when the client uploads a bank statement they forgot earlier. The developer's workaround is to throw the run away and start over with both spreadsheets, which loses the conversation so far.

Claude Managed Agents does not require that. A session (one running conversation with an agent) has resources, such as files, and the Claude PHP SDK can attach another file while the session is open. Upload the file first, then pass its ID to `resources->add` under the SDK's `beta` namespace:

```php
use Anthropic\Core\FileParam;

$file = $client->files->upload(
    file: FileParam::fromResource(fopen('data.csv', 'r'), contentType: 'text/csv'),
);
$resource = $client->beta->sessions->resources->add(
    $session->id,
    type: 'file',
    fileID: $file->id,
);
echo "{$resource->id}\n"; // "sesrsc_01ABC..."
```

The session ID comes first, positionally. The returned resource has its own `id`, shaped like `sesrsc_01ABC...`.